**How to find older chats and artifacts with Your library in Claude**

Your library is an entry in Claude's sidebar that gathers chats and artifacts together. It replaced the sidebar's Artifacts row for some users and serves as a single place for returning to past conversations and to artifacts. These steps cover confirming access and opening it.

1. **Check the plan.** Your library is offered on the individual plans: Free, Pro, Max, and Ultra. Team and Enterprise plans keep the Artifacts row.
2. **Check the platform.** Your library is available on the web and in Claude Desktop. The mobile apps keep the Artifacts row.
3. **Find the row.** In the sidebar, look below Projects and above Scheduled. Your library sits between those two entries.
4. **Open it.** Opening Your library in the sidebar is the step that gets a user started.
5. **Go back to earlier work.** Older chats and artifacts are both reachable from there.

Chats and artifacts that existed before the Artifacts row turned into Your library were all kept, so earlier material is still present after the change.

If the sidebar still shows Artifacts where Your library was expected, steps 1 and 2 point to two known explanations: the account is on a Team or Enterprise plan, or Claude is open in one of the mobile apps.